"Get the user's ZAK" is a Zoom Users endpoint with two listed granular OAuth scopes, `user:read:zak` and `user:read:zak:admin`, and no `:master` variant. The scopes reference in the partner-built Zoom plugin for Claude (anthropics/knowledge-work-plugins) treats two other token endpoints differently. "Get a user's token" uses `user:read:token` and "Revoke a user's SSO token" uses `user:delete:token`, each in unsuffixed, `:admin` and `:master` forms.